A retired bus driver sees several doctors and has started using Claude to think through everyday questions. He wonders whether Claude could work from his own medical history, so that what it tells him relates to his situation and not to people in general.

HealthEx is a plugin listed in the Claude marketplace that addresses this. It connects Claude to a user's health records. The listing's tagline reads "Connect your health records for personalized insights," and its description says that HealthEx enables "personalized insights and proactive health management through secure data access." Those benefits, including the description of the data access as secure, are the listing's own claims.

To get started, he would open the HealthEx page at claude.com/marketplace/plugins/healthex and choose "Add to Claude," a link that opens in a new tab.